**Who coordinates parallel workers in Claude Code**

Self-coordination through direct messages, with a shared task list added for agents that have the Task tools, marks the fully independent workers of a Claude Code agent team, known as teammates; this feature is experimental. By contrast, workers whose results flow back to the caller while the main agent manages everything are subagents. Both kinds get a context window of their own. Messaging between workers is not exclusive to teams, since subagents given a name by Claude at spawn time can message one another too.